While drawing an architecture diagram for a product-roadmap assistant, a developer notices that traffic between Claude and her company's private planning tools passes through another company's network. A teammate asks whether that company can see the tool calls.

In MCP tunnels on Claude Platform, a research preview on the Claude API that connects a workspace to private Model Context Protocol (MCP) servers, the transport does run on Cloudflare's network. Cloudflare still cannot read request or response payloads. The reason is inner TLS, an encryption layer that starts at Anthropic's back end and ends at the proxy, Anthropic's routing component running inside the customer's network. The proxy terminates that layer with a certificate that only the customer holds. What Cloudflare does receive is connection metadata. The accurate label for the diagram is that payloads are unreadable to Cloudflare while metadata about the connection is visible.